**Q: We run everything through queue workers that get recycled often. Is polling a Claude Managed Agents session a good fit, and what do we give up?**

Polling suits that setup well. Calling `events.list` on the session (`client.beta.sessions.events.list` in the Python SDK) is stateless, survives process restarts, and composes cleanly with webhook handlers and queue workers that don't want to hold connections open.

You pay in latency and hidden progress. Nothing new is visible until the next poll, so feedback is bounded by your poll interval, and a long agent turn looks like silence until it's done. Streaming makes the opposite trade: it shows each tool call and partial message as the server emits it, but requires a long-lived SSE connection.